**Q: Where does the cease-desist skill save its triage memo?**

In receive mode, which triages an incoming cease-and-desist letter, Step 6 of the `/ip-legal:cease-desist` skill in Anthropic's claude-for-legal ip-legal plugin writes the memo to this path:

```
<matter-folder>/cease-desist/inbound/<slug>/triage.md
```

If matter workspaces are turned off, the memo goes at practice level instead. Two items sit at the top of the memo template, before the title. The first is a work-product header, which differs by the user's role as set in the plugin config. The second is a privilege inheritance block, a short statement of whether the memo is privileged, chosen by role and matter type.